As a safeguard, a PHP developer at a real-estate listings site compares a timestamp on each page of a long Claude cost report, expecting a mismatch to flag data that shifted mid-download. The check has never fired.

It can't fire. In the Usage and Cost Analytics API's beta reports by project and project tag (header `analytics-usage-cost-2026-08-24`), each response carries `data_refreshed_at` next to `data`. PHP and Java name the timestamp `dataRefreshedAt`; C# and Go use `DataRefreshedAt` and `Data`. Every page of a report repeats the first page's timestamp, so a change between pages stays invisible to it.

The timestamp is useful across separate requests: if a grouped report and its total carry different values, the data was refreshed in between. When timestamps match, all pages were read and the sums still disagree beyond rounding, he should send both requests again.